**Q: Haloo's Claude integration is just a knockout search, isn't it?**

No. Haloo's listing in the Claude marketplace says the opposite: Haloo performs "a deep, full clearance search, not a knockout." By Haloo's own description, the search is built on examiner methodology and trained on real-world trademark outcomes. The listing supports the "full search" label by pointing to the kinds of conflict it looks for, which include phonetic, visual, conceptual, and related conflicts as well as identical ones. These are Haloo's claims about its own product, as presented on the Haloo Trademark Clearance page.